# Mismatched types in a surf shop's product checker

A surf shop's Rust tool is meant to show Claude two wetsuit photos and the supplier's spec sheet, then ask one question about all three. The developer listed everything in one array, and the compiler complained that the elements have different types.

Mixing content in one user message is supported by the Anthropic Rust SDK (in beta). The array given to `MessageParam::user([...])` can hold several images, a document and text. Every `ImageBlockParam` and `DocumentBlockParam` needs `.into()` at the end, while `ContentBlockParam::text(...)` is placed without it:

```rust
let photo = tokio::fs::read("wetsuit.png").await?;
let question = MessageParam::user([
    ImageBlockParam::from_bytes(photo, Base64ImageSourceMediaType::Png).into(),
    ImageBlockParam::from_url("https://example.com/photo.jpg").into(),
    DocumentBlockParam::from_file_id("file_abc123").into(),
    ContentBlockParam::text("How do these compare?"),
]);
```

The images here come from local bytes and a URL, and `file_abc123` stands for the ID of the uploaded spec sheet.